Step 5 of the clinical-trial-protocol skill, titled "Concatenate Final Protocol", is the skill's last step. The skill belongs to the healthcare plugin in Anthropic's GitHub repository anthropics/healthcare, and the step's instructions are in `references/05-concatenate-protocol.md`. This subskill is the final assembly step: it takes the protocol section files written in Steps 2, 3 and 4 and joins them into a single, complete protocol markdown file. It generates no content of its own.